**`anthropic-version` and `anthropic-beta` on List Work Items**

`anthropic-version` and `anthropic-beta` are the two optional headers listed for the Claude API's beta List Work Items endpoint (`GET /v1/environments/{environment_id}/work`). The first is a string, and the second is an array of `AnthropicBeta` values. Anthropic's curl examples for the endpoint send them with these values:

```bash
-H 'anthropic-version: 2026-10-21' \
-H 'anthropic-beta: managed-agents-2026-04-01'
```